With MCP tunnels on Claude Platform, a research preview for reaching private Model Context Protocol servers, the connection to the tunnel edge is opened from within your network and is outbound-only. Encrypted traffic from Anthropic then travels over it to your proxy. The piece doing this work is cloudflared, the open-source connector from Cloudflare. Together with the proxy, it makes up the two-part tunnel stack that you host in your network.